`CustomID` and `Params` are the two properties set on each entry of `BatchCreateParams.Requests` when creating a batch with the Claude Message Batches API in the Anthropic C# SDK. `CustomID` is a string that labels the request, such as "req-1". `Params` is an object carrying the message parameters, here `Model`, `MaxTokens` and `Messages`. One entry in the `Requests` list looks like this:

```csharp
new()
{
    CustomID = "req-1",
    Params = new()
    {
        Model = "claude-opus-5-6",
        MaxTokens = 1024,
        Messages = [new UserMessageParam { Content = "Hello" }],
    },
}
```